Some tasks can only be done by clicking through a graphical interface, and some desktop tools offer no command line. For these, Claude in the Code tab of Claude Desktop can open apps and operate the screen itself, a capability called computer use. Keep the risk in mind: it acts on your real desktop, reaching anything you approve, whereas the sandboxed Bash tool does not share that trust boundary. Claude does check every action and flag possible prompt injection in what appears on screen.